Getting from scattered posts to a finished weekly digest takes five stages in one Claude Managed Agents quickstart. The agent is first told to find matching posts from the time window, then to group them by theme, and third to write up every group. The fourth stage names the people who generated the most discussion. The fifth puts a dated page into Notion, under the team's field-watch database. This sequence is the prompt of Field monitor, whose agent runs on `claude-opus-5-6`.